Tomás owns the Claude account at a research consultancy. He has given several analysts generous personal spending allowances, and when he adds them up, the total is larger than the cap he set for the whole company. He worries that the analysts together could run the bill past that company figure.

They cannot. Spend limits on Claude Enterprise plans are arranged in three levels (Organization, Group controls and Individual), and they cascade: a user can never exceed the organization-level limit, whatever that user's own limit says. The organization limit works as the hard ceiling.

The ceiling has a cost that Tomás should plan for. When it is hit, all accounts lose access to Claude Enterprise, including people who spent little. As Primary Owner or Owner, he can review the organization limit and the analysts' limits in Organization settings → Usage.